**Questions about data storage and retention in Claude Managed Agents**

Claude Managed Agents (beta) runs an agent's tools either in a cloud environment, where Anthropic runs the sandbox, or in a self-hosted sandbox, where a program of yours called a worker runs them on your infrastructure.

*What does Anthropic receive when the agent uses a cloud environment?*
The conversation history, tool results, skills, memory stores, and the sandbox's files and state.

*What drops off that list with a self-hosted sandbox?*
The sandbox's files and processes stay on the worker. Conversation history, tool results, skills, and memory stores continue to reach Anthropic.

*Why do tool results leave the worker at all?*
The model receives the result of each tool call through the Managed Agents service, which Anthropic operates. History and results therefore go there whichever environment you pick.

*Does the choice of environment affect compliance coverage or retention?*
No. Neither option alters the compliance coverage of Managed Agents or how long it keeps conversation history.

*How long does a transcript last?*
Until you delete it. Sessions are stateful resources.

*Is zero data retention (ZDR) available?*
Managed Agents is not eligible for ZDR, apart from self-hosted Managed Agents under Legacy ZDR.

*Does a self-hosted sandbox count as "self-hosted Managed Agents"?*
They are separate things. With self-hosted Claude Managed Agents you operate the whole service, not only the sandboxes, and agents, sessions, and session history are stored on your infrastructure. Even so, each model request by default sends the conversation history and tool results to Anthropic. To request access, contact your Anthropic account team.